A procurement analyst reads a package registry page that labels a database component as open source, yet a colleague has heard its terms are restrictive. She wonders whether the registry label is enough to rely on in a legal memo.

For the oss-review skill in the ip-legal plugin of Anthropic's claude-for-legal repository, it is not. The skill's pre-delivery quality checklist requires that the license text was read, not just metadata, for any copyleft or non-OSI finding. Non-OSI here means source-available licenses such as SSPL, BUSL, Commons Clause or the Elastic License, which the skill says are not open source.

The skill gives its reason: LICENSE files can be wrong and package metadata can be stale. If the component turns out to carry one of those licenses, Claude must have read the actual terms before reporting that finding.